**We call Claude through a cloud provider rather than Anthropic directly. I was under the impression the bash tool only works on the first-party API. True?**

It isn't limited that way. The bash tool, which lets Claude request shell commands that your application runs, has stable status on the Claude API and on several other platforms. On AWS, it is stable on Amazon Bedrock, including bedrock-runtime, and on Claude Platform on AWS. On Google Cloud, it is stable on Claude Models on Google Cloud in both the Anthropic managed and Google managed forms. Microsoft Foundry has it as stable too. The current tool version, `bash_20250124`, requires no beta header.